`managed-agents-2026-04-01` is the beta header that REST requests carry when they monitor or control the work queue of a Claude Managed Agents self-hosted environment. Two endpoints do this job:

```
GET  /v1/environments/{id}/work/stats
POST /v1/environments/{id}/work/{work_id}/stop
```

Alongside the beta header, each request authenticates with `x-api-key`. The environment key, which a worker uses as `ANTHROPIC_ENVIRONMENT_KEY`, is not the credential for these endpoints. The requests should come from outside the worker host, since `ANTHROPIC_API_KEY` set on that host is exposed to agent tool calls.